# Worked example: a pilot and first wave on Claude Desktop on 3P

An organization on Claude Enterprise is moving to Claude Desktop on 3P, with Amazon Bedrock as its third-party inference provider. It follows the approach Anthropic recommends: waves of users, an overlap period with both products running, a firm cutoff date, and a short checklist per user. Planning, environment setup, and user preparation are finished, so it has reached the fourth of five phases, the pilot and waves. Only the wind-down of Claude Enterprise comes after.

**Confirming the mode.** On a pilot laptop, the device admin selects Help > Troubleshooting > Generate Diagnostic Report. In the exported file, `deployment-mode.txt` shows that the app is in third-party mode.

**Choosing the group.** The pilot mixes roles. This organization has Claude Code CLI developers, a restricted model, and two identity groups, so it includes a developer, a user of that model, and someone from each group.

**Running the tests.** The group tries the import, every connector, and web search from both office and home networks. It checks the Primary Owner's history and what a user sees when a request is flagged. It also resumes a CLI session, reviews cost reporting by user, and looks at how spend appears in the provider's billing console.

**Measuring wave one.** The admin sets `otlpDesktopLogLevel` to `info`, because `desktop_claude_ai_import` is an info-level event and would otherwise not arrive. The event is logged once per claude.ai history import. Suppose 40 events come from 34 distinct users. The figure to report is 34, since a user can import more than once.

The organization keeps claude.ai available until its last wave has imported.